**Removing an org admin from just one Claude Platform workspace**

*An organization admin has no business in one of our workspaces. I figured I'd remove him there or lower his workspace role. Does the same go for billing members?*

Neither move is permitted while he remains an organization admin. Admins and billing members cannot be removed from workspaces, and their workspace roles cannot be changed, for as long as they hold those organization roles.

There is one exception: a billing member can be upgraded to the Workspace Admin role.

Every other adjustment starts at the organization level. Change the person's organization role first, for example from admin to developer, and then manage their workspace access.